**We deleted some sessions a while back and their volumes are still there with results we want. Can I fetch those after upgrading self-hosted Claude Managed Agents on Kubernetes?**

Get them first. Some earlier releases keep the `/workspace` volumes of deleted sessions, which may be why yours still exist. Upgrading from one of those releases deletes such volumes permanently, so copy out every file that you need before you start the upgrade.

After the upgrade, deleting a session also frees its volume, usually within 20 minutes. The storage class matters as well: with a reclaim policy of `Retain`, a volume's disk and files outlast any deletion.